**Can I use a beta feature inside a batch with the Claude Java SDK?**

*I'm fairly new to this. My batch jobs all run through `client.messages().batches()`, and now I want one of them to use a feature that's still in beta. Do I keep the same client calls?*

The client path changes. A Message Batch (a set of Messages API requests processed asynchronously) that needs a beta feature goes through `client.beta().messages().batches()` in the Claude Java SDK. The only difference in the chain is the extra `.beta()` after `client`:

- Without beta features: `client.messages().batches()`
- With a beta feature: `client.beta().messages().batches()`

Switching paths also changes your imports, because the beta path has its own classes in `com.anthropic.models.beta.messages.batches`. Batches that need no beta feature can stay on `client.messages().batches()`.